**Q: Our team tracks which Anthropic features we depend on are still beta. Where do async tools land, and does it change how we call them from Python?**

Put them in the beta column. Async tools are part of Claude Managed Agents, which is in beta under the beta header `managed-agents-2026-04-01`. They let a client run a slow custom tool in the background and message the agent while it runs.

The Python SDK reflects that status in its call paths, which sit under `client.beta`. An async-tools client uses three of them: `client.beta.agents.create` defines the agent, `client.beta.sessions.events.send` sends user messages and tool results to a session, and `client.beta.sessions.events.stream` reads the session's events. Use the latest version of the SDK, and create the client with `client = Anthropic()` after `from anthropic import Anthropic`.